Whether a browser supports audio, video and screen sharing can be checked in the Zoom Video SDK for Web with one static call. The answer comes back as three true-or-false fields named `audio`, `video` and `screen`, the last of which covers screen share, and together they form the `MediaCompatibility` interface. The method that returns this object is `checkSystemRequirements()` on the `ZoomVideo` module, as listed in the reference of the partner-built Zoom plugin.

```typescript
const compat = ZoomVideo.checkSystemRequirements(); // MediaCompatibility
compat.audio;  // boolean
compat.video;  // boolean
compat.screen; // boolean, screen share support
```